**A federated connection still fails after troubleshooting: where to go next**

Suppose a gateway, AWS role, Google Cloud identity, or authorization server connected to Claude Tag keeps failing, and no troubleshooting entry fixes it. At that point, gather the details of the request that failed, such as when it happened, where it happened, and what error Claude showed, and leave every token out. The people to send those details to are your Anthropic account team, who take reports about Claude Tag's federated agent access when the documented fixes don't resolve the problem.